**Can I send a "still running" placeholder and then the real result?**

*With async tools on the Claude Messages API, my code told the model a call was in progress and delivered the output later. I plan to do the same two steps in a Managed Agents session. Will that work?*

No. The two features share a name but are separate. In the Messages API, your code is responsible for telling the model that a call is still running and for sending its result later. In Claude Managed Agents, the server does that job for a session created with `async_tools={"type": "enabled"}`, and each call gets at most one result.

Drop the placeholder step from your Managed Agents client. Run the tool and send the real result once, when you have it.